**Building continuous evals: tasks and prerequisites**

Continuous evals, as Anthropic's AI-native SDLC playbook sets them up, begin with the platform engineer collecting 20 to 50 real tasks from recent work along with their expected or accepted outcomes. Each task is then written as an eval, meaning the prompt plus the checks that define acceptable: tests pass, lint clean, behavior unchanged, policy followed. Before starting, a team needs a CLAUDE.md, the feedback loop through which Claude verifies its own work, CI that can run Claude Code non-interactively, and an API key with budget for eval runs.